A wedding-planning agent swaps its standing instructions mid-task: when it has been comparing venues in silence, the code adds "tell the couple where things stand", then takes the line out again a step later. The developer wants an instruction that expires by itself.

Turn-scoped system messages on the Claude API (beta) do that. One is an entry in `messages` with `"role": "system"` and `"clear_at": "next_user_message"`, and Claude follows it only until the next user message arrives. In Python:

```python
messages.append(
    {
        "role": "system",
        "content": "Say in a few words what you're doing, then continue.",
        "clear_at": "next_user_message",
    }
)
response = client.beta.messages.create(
    model="claude-opus-5-6",
    max_tokens=16000,
    betas=["mid-conversation-system-clear-at-2026-08-21"],
    tools=tools,
    messages=messages,
)
```

The `mid-conversation-system-clear-at-2026-08-21` beta enables the field. The entry goes after the tool results and is never deleted from `messages`, which keeps the prompt cache matching and later thinking blocks valid.